The owner of a patent-sketch description service has stayed on Claude Opus 4.8 as a thrift measure, reasoning that older models get discounted the way last year's phones do.

The base prices say otherwise. Claude Opus 4.8, a legacy model, is billed at $5 per million input tokens and $25 per million output tokens. Claude Opus 5.6, the current Opus model and the suggested migration target, is billed at $4 and $20.

For a month with 20 million input tokens and 4 million output tokens, Claude Opus 4.8 comes to $100 plus $100, or $200. The same token counts on Claude Opus 5.6 come to $80 plus $80, or $160. These are base rates, before any Batch API discount or prompt caching. Staying on the legacy model is the more expensive choice per token.